When a trip-cost estimator's reply comes back with `stop_reason: "pause_turn"`, its code sends "please go on" as a user message, and the API rejects it.

The estimator uses message threads (Claude API beta), sending the `thread` field itself. A paused turn accepts no new `user` message. It's resumed by a continue request from the paused response's `id` with an empty `messages` list. In this Python example, `paused` is that response, and the thread was created without other fixed fields.

```python
resumed = client.beta.messages.create(
    model="claude-opus-5-6",
    max_tokens=1024,
    messages=[],
    thread={"type": "continue", "previous_message_id": paused.id},
    betas=["message-threads-2026-08-12"],
)
```

If this returns a 404 error, the estimator replays the full conversation, including the paused response, in a new create request. Requests that enable Resumable Messages (beta) follow other steps after a `max_tokens`, `server_timeout`, or `pause_turn` stop.